**Keeping two Claude Code sessions from colliding**

Suppose one Claude Code session is adding a feature and another is fixing a bug in the same repository, and their changes must stay apart. Each session needs its own copy of the files to edit. The git mechanism that provides this is the worktree: an additional working directory with separate files and a separate branch, connected to the same history and the same remote as the main checkout. Give each Claude Code session its own git worktree and both tasks can proceed at once.